Three members of a drug discovery group worry their manager for different reasons. One has been repairing the same assay for months. Another presents excellent plans but seldom runs anything. The third jumps between bench work and rethinking the project with no pattern.

Each matches a common failure mode named in the Decision Tree Navigation skill of Anthropic's bio-research plugin, where Level 1 means doing the work and Level 2 means strategic evaluation. The first person is "Stuck in Level 1," troubleshooting endlessly without reassessing the plan. The second is "Only Level 2," a brilliant strategist who never rolls up their sleeves. The third has "No rhythm," switching randomly instead of deliberately.

The skill's answer to all three is deliberate alternation. Since the two levels cannot be done simultaneously, a researcher should move back and forth between them frequently and on purpose.